A JSON Schema is the specification that describes a tool function to Claude. Every tool function (a plain function you write for Claude to call) needs one, and you write it once the function exists. The schema tells Claude which arguments the function requires. It also helps Claude understand when the tool is appropriate and how to use it. This holds for each tool built in the Claude with Amazon Bedrock course.